Who started a usage-limit wait decides whether it outlasts certain changes in Claude Code (v2.1.234 or later). Suppose the claude.ai limit's reset shifts to more than 24 hours out, or the `autoContinueAtUsageLimit` setting gets switched off mid-countdown. A countdown that Claude Code began by itself stops at that point without continuing the task. A countdown you chose deliberately is unaffected by either change and runs on. The deliberate kind comes from the **Wait here, then continue automatically** row of `/rate-limit-options`.